**With summarized thinking, how do I tell progress notes from reasoning?**

*I already use `display: "summarized"` on Claude Opus 5.6. Is there a flag on the block that I've missed? And would `"titles"` help?*

You haven't missed one. Progress updates (beta on the Claude API) are notes Claude writes before tool calls, and they are `thinking` blocks just as reasoning is. Under `display: "summarized"` the updates do have text, but nothing marks them as different from reasoning blocks. Under `display: "titles"`, an update block holds at most one thinking title.

For a dependable distinction, use `display: "updates"` with the `thinking-display-updates-2026-08-18` beta, where any `thinking` block that has text is an update.